With submissions closed, a film festival needs a short program note for every entry. The developer writing the .NET script wants to hand Claude the whole pile at once, come back later and collect the notes, and is working out which calls that takes.

The Message Batches API fits, and the Anthropic C# SDK covers it with three methods on `client.Messages.Batches`, used in order:

1. `Create` submits the requests in a `BatchCreateParams` object and returns the batch.
2. `Retrieve` fetches the batch again by ID, repeated until `ProcessingStatus` is `"ended"`.
3. `ResultsStreaming` reads the result of each request.

Once `Create` has filled the `batch` variable, steps two and three look like this:

```csharp
while (batch.ProcessingStatus != "ended")
{
    await Task.Delay(TimeSpan.FromSeconds(60));
    batch = await client.Messages.Batches.Retrieve(batch.ID);
}

await foreach (var item in client.Messages.Batches.ResultsStreaming(batch.ID))
{
    Console.WriteLine(item.CustomID);
}
```

Results can come in any order, so `item.CustomID` identifies the film.